Reachability, impact and defenses are the three angles from which voters on the verification panel judge a candidate finding. They do not describe the researchers who hunt for bugs, since each researcher works from a vulnerability category, a single one or all those its group retained. Attributing the panel's trio to the researchers is forbidden in CLAUDE-SECURITY-RESULTS.md by `report-spec.md`, the report spec of the Claude Security plugin for Claude Code.